**How much can risk detection cost per day, and where do I see it?**

*Finance asked me for a worst case. I have the `user` role on our self-hosted Claude Managed Agents install and can't find a cost figure for the checks I ran.*

The ceiling on risk detection spend is $2,000 USD a day at list prices, which gives you the worst-case daily number. You can't find per-check costs because of your role. Only the `admin` role can see what a check cost. The `user` and `developer` roles can run a check, but they can't view its cost, so ask an administrator for the actual figures.